Two co-leads of a hospital-scheduling product, Marek and Inès, could not agree on which of twelve requests to build first. Marek wanted a recognized method rather than another argument, and he asked whether their Claude setup had one built in.

Anthropic's Product Management plugin includes a skill for this, named `roadmap-management`. It covers three things: prioritization frameworks, roadmap formats and dependency mapping. The two prioritization frameworks it names are RICE and MoSCoW, so Marek and Inès can pick either one as a shared basis for ranking their twelve requests. The roadmap formats matter once the ranking has to be laid out as a plan, and dependency mapping matters where one request waits on another. The plugin's command for roadmap work is `/roadmap-update`, which updates, creates or reprioritizes a roadmap.